**We already issue workload identities with SPIFFE. Do I still have to copy tokens and certificates by hand when setting up an MCP tunnel?**

You don't have to. For MCP tunnels on Claude Platform (research preview), SPIFFE counts as an OIDC identity provider, as do a Kubernetes cluster and cloud IAM. With such a provider, choose programmatic access through Workload Identity Federation: your stack mints short-lived API tokens, fetches the tunnel token, and generates and registers a CA certificate automatically. That route requires permission to manage federation rules, a registered OIDC issuer, and a federation rule with the `workspace:manage_tunnels` scope. Manual credentials, meaning the tunnel token from the Claude Console plus a server certificate signed by a CA you register there, suit teams without an OIDC provider and anyone who is testing.